A hobbyist follows several old tutorials to build a Discord bot for a tabletop gaming group. One tutorial uses Sonnet 3.5, another 3.7, another 4, and the most recent 4.5. He wants to know which one to trust.

None of them names a model that the Claude API still offers. Claude Sonnet 3.5, Claude Sonnet 3.7 and Claude Sonnet 4 (also written 4.0) are retired. Claude Sonnet 4.5 is retired on Anthropic-operated platforms, although Amazon Bedrock's `bedrock-runtime` still serves it. Retired models are no longer available, so their IDs need replacing. The suggested substitute is identical in all four cases: Claude Sonnet 5.6, model ID `claude-sonnet-5-6`. His bot calls the Claude API directly, so he uses that ID whichever tutorial he keeps.